Claude's monthly recap (the Reflect page, on Free, Pro, Max and Ultra plans with memory on) reads Claude Code sessions and Cowork tasks that run in the cloud, but it can miss some of them. If you ran many, only the newest are read, so older ones can be missing. For a long session, only the start is read, and in a few cases a long session is left out. A session can also be missing if it couldn't be read when the recap was made.